A teacher recording lessons wants the filler sounds and long silences trimmed automatically but fears the cuts will land mid-word. Thariq Shihipar of Anthropic had a similar doubt while editing the Claude Fable launch video with Claude Code, as he recounts in "A field guide to Claude Fable 5: Finding your unknowns" (July 6, 2026). He knew Claude could use code to edit videos and transcribe them. What he wasn't sure of was whether it was accurate enough. So he asked for an explanation: how transcription like Whisper worked, and whether he would be able to accurately cut out things like ums or large pauses using ffmpeg. Video editing was a new domain for him, and he started from the part he already knew. The teacher could open with those same two questions.